`https://api.anthropic.com` has a specific job in a Claude Platform OAuth (beta) integration: it receives user profile calls and the Claude API requests that bill a customer. It is not where the OAuth protocol steps go. Those use `auth.claude.com`, with `/oauth/authorize` for the approval page, `/v1/oauth/par` for pushed authorization requests (PAR), `/v1/oauth/token` for the token endpoint and `/v1/oauth/revoke` for revocation.